arXiv, Hacker News and lobste.rs are searched alongside high-signal blogs from OpenAI, Anthropic, DeepMind and the well-known substacks when this Claude Managed Agents agent begins its work. A post qualifies when it matches the given topic and falls inside a lookback window, which is 7 days unless another window is supplied. This search is the first step in the instructions of the Field monitor quickstart.